The brewery's label-copy rules work well in the inventory app, where a developer uploaded them through the Claude API. The head brewer then opens claude.ai, asks for a new label, and can't find the rules anywhere.

Nothing is broken. The rules are a custom Agent Skill, a reusable instruction package for Claude, and custom Skills do not sync across surfaces. A Skill uploaded through the API is not available on claude.ai. The reverse also holds: one uploaded to claude.ai must be uploaded to the API separately. Claude Code is a third, independent home, where Skills are directories on the filesystem, apart from both of the others. The developer uploads the Skill to claude.ai as a zip file, which is available on Pro, Max, Ultra, Team, and Enterprise plans with code execution enabled. From then on she manages each copy separately.